The brand-style skill in Anthropic's Small Business plugin ties two output formats to connectors. Notion output needs the Notion connector, and Claude asks where in the workspace the pages should land. Canva output needs the Canva connector. If that connector is connected, Claude runs `list-brand-kits` and asks once which brand kit to apply, with none as an option. If it isn't connected, the first skill that delivers to Canva asks the brand kit question instead.